An explicit design spec is followed precisely by Claude Sonnet 5, which lets a detailed brief override the model's default look. A sample landing-page brief for a supplement brand fixes a 4px corner radius across cards, buttons, inputs, and media frames, and names Alumni Sans SC for the sub texts. It orders the page as hero, benefit grid, formulation or ingredients section, then CTA. Its hover and color lines read:

```text
Buttons should be flat and precise, with subtle hover changes using transition: all 160ms ease out where brightness and border contrast shift slightly rather than using dramatic motion.

Color palette should stay within this range:
#E9ECEC, #C9D2D4, #8C9A9E, #44545B, #11171B.
```